Code Review has its own dashboard, which covers review activity and spend. It stands apart from the two Claude Code analytics dashboards: the one at claude.ai/analytics/claude-code for Claude for Teams and Claude for Enterprise plans, and the one at platform.claude.com/claude-code for API customers on the Claude Console. Code Review usage is viewed in the Code Review dashboard.